**I'm sketching the architecture for a browser agent on the Claude API. Who is responsible for what when it comes to tabs?**

With the browser use tool (`browser_toolset_20260801`), a client toolset whose calls run in your own browser automation, the split is as follows. Your application is the authority on which tabs exist. It gives each tab a `tab_id` and reports the state in a `browser_state` content block inside the tool result.

The API does the translation: it renders the block's `tabs`, plus any download entries found in `state_changes`, into text. Claude reads that rendered text and never receives the block directly, then refers to tabs by `tab_id` in calls such as `switch_tab`. Your design therefore needs a tab registry on the application side.